Last spring, a warehouse-robotics software company tried Anthropic's safeguards program for its own engineers and later stopped using it. Today it wants to reuse that same Claude organization to extend the program to distribution centers that buy its product.

The history matters even though the internal use has ended. On Claude Platform, an organization that has, or once had, Enterprise Frontier Safeguards (EFS) only for the company's own use needs an extra check during the access step. The company has its Anthropic account team confirm that it can offer EFS to customers, and it does so before continuing with setup.

If the company has no account team, it contacts the Anthropic sales team at claude.com/contact-sales. The company's internal use of Claude must also stay in a different organization from customer traffic.